An agency account manager named Tomás handles ChatGPT advertising for several clients. He would like an assistant to take over the setup work, but he worries about a budget being raised or a bid being changed without his knowledge.

The Claude marketplace listing for OpenAI Ads by Markifact addresses that worry in one sentence: "Every change waits for your approval." By that account, Tomás signs off before a change to a budget, a bid or a campaign goes ahead.

The listing also describes how much work the plugin can take on. It says that Markifact's OpenAI Ads (ChatGPT ads) MCP builds campaigns, ad groups and ads. It manages budgets, bids, audiences, pixels and product feeds, and it pulls performance reports. Tomás can therefore hand over construction, upkeep and reporting while keeping the decision on each change.